# Retry policy for requests that redefine tools

A client of the Claude Messages API can define a tool by value: it appends a system message whose `tool_addition` block wraps the full tool in a `tool_definition`. The capability is in beta under the `inline-tools-2026-09-15` header, on models such as `claude-opus-5-6`. This policy sorts failures by what the client does next.

**Outcome unknown: resend as is.** When the client can't tell whether a definition went through, it sends the definition again. An identical definition has no effect the second time. The copy has to match, because different content under the same name is an update. It replaces the earlier definition from that position onward, which is how a schema is changed or a server tool is moved to a newer version.

**Every retry: rebuild the full header list.** If a server tool defined earlier in the conversation requires its own beta header, that header belongs on every later request, retries included. The inline header doesn't cover it.

**400 with `tool_name_conflict`: rename.** This value of `error.details.error_code` means that the definition reused a name held by a different type of tool. Choose another name. Upgrading the same tool to a newer version doesn't cause this error.

**400 with `available_tools_limit_exceeded`: shrink the tool set.** One of four ceilings was passed:

- Deferred tools (`defer_loading: true`) available after any message number more than 10,000.
- Tools defined after the first user message and available after any message number more than 10,000.
- Definitions sent after the first user message that remain available after any message add up to more than 4 MB (4,194,304 bytes).
- The rendered tool text is larger than 4 MB (4,194,304 bytes).

Both 400 errors describe the request's content, so the client changes the request before sending it again.